**Annotations on a search tool in a v1 TypeScript MCP server**

Four hints accompany the user search tool when it is added to the server:

```typescript
annotations: {
  readOnlyHint: true,
  destructiveHint: false,
  idempotentHint: true,
  openWorldHint: true
}
```

Only `destructiveHint` is false. The `annotations` object sits beside `title`, `description` and `inputSchema` in the second argument of `server.registerTool`, after the tool name and before the handler. The tool carrying these values is `example_search_users`, from the complete example in Anthropic's Node/TypeScript MCP Server Implementation Guide (mcp-builder skill), a guide limited to projects that already depend on SDK v1.